**`org_data_export_accessed`**

`org_data_export_accessed` is the `type` of the `OrgDataExportAccessed` object in Anthropic's Compliance API activity feed (`GET /v1/compliance/activities`). It records that an organization data export file was accessed or downloaded via a signed URL. This activity concerns retrieval of the file, which sets it apart from `org_data_export_started` and `org_data_export_completed`, the types that record the start and the completion of the export itself.